**When does the old Intuit QuickBooks connector for Claude actually go away?**

There are two dates to track for the plugin listed in the Claude marketplace as "[Retiring] Intuit QuickBooks". It leaves the directory on Dec 22, 2026, and it stops working in January 2027. These are separate events. The first is its removal from the directory, and the second is the point at which the connector itself no longer functions. The listing gives an exact day for the removal but only a month for the shutdown. The "[Retiring]" label at the front of its name marks it as the connector being retired, as distinct from the one named simply Intuit QuickBooks.